Adding more print statements has told a trivia-night question writer's developer nothing new. The app runs on AWS Lambda and signs in to the Claude API with Workload Identity Federation (WIF), which swaps an AWS-signed identity token for an Anthropic access token. The swap comes back as a `401` `authentication_error` whose message is `Authentication failed`.

That response is opaque: it never says why the token was refused, so parsing the body will not help. The deny reason is recorded in the Claude Console, on the authentication history page at `https://platform.claude.com/keys/workload-identity?tab=history`. The developer should open that page and read the reason before changing any configuration. With tokens from AWS Security Token Service (STS), the most frequent AWS-side cause is an `iss` claim that differs from the registered `issuer_url`.